**Can I just lend the agent my admin account for our vendor dashboard? It's running on Claude's browser use tool and I trust my own prompt.**

Don't use the admin account. Your prompt isn't the only text Claude reads: with `browser_toolset_20260801`, page content can carry a prompt injection, meaning instructions planted to redirect the model. The way to cap the damage is to keep Claude isolated from sensitive data and sensitive actions, so that a successful injection finds little within reach.

First see whether the task can be done without signing in. If a logged-in session can't be avoided, create a dedicated account with low privileges for the agent. Even then, keep a human confirming any action that changes the account.